**Q: One shared HTTP wrapper handles both our Claude Messages calls and our Admin API calls. The key is scoped to the organization. Which requests get the workspace header?**

A: Split the two paths in your wrapper. A Developer API key scoped to the organization works in several workspaces, so each Claude API request, Messages calls included, has to say which one it's for through the `anthropic-workspace-id` header:

```http
anthropic-workspace-id: wrkspc_01AbCdEfGhJkLmNpQrStUvWx
```

The Admin API, which manages the organization, is the opposite: its requests refuse this header, so leave it off them. A wrapper that stamps the header on everything will break the Admin API calls, and one that never sends it will get a 400 `invalid_request_error` on the Claude API calls.